**Q: Before I start the Chief of Staff breakout in the agent-sdk-workshop, what's the story? Who am I playing, and what counts as good output?**

You play the chief of staff to a startup CEO whose board meeting is tomorrow. The agent you build in this breakout of Anthropic's agent-sdk-workshop has to gather the right information from mock calendar entries, documents and a knowledge base, then turn it into something the CEO can actually use. The target is concrete: 90 seconds of reading, not 20 minutes of back-and-forth. Judge each run against that. The default task matches the scenario, since it is board meeting prep.